`http://169.254.169.254/metadata/identity/oauth2/token` is the Azure Instance Metadata Service (IMDS) address where a VM or VM Scale Set requests its managed identity's Microsoft Entra token. To get one for exchange with the Claude API in Python, send the `Metadata: true` header and name the audience app registration in `resource`:

```python
import requests

response = requests.get(
    "http://169.254.169.254/metadata/identity/oauth2/token",
    headers={"Metadata": "true"},
    params={"api-version": "2018-02-01", "resource": "api://<APP_ID>"},
    timeout=5,
)
response.raise_for_status()
token = response.json()["access_token"]
```

A resource with multiple user-assigned identities selects one by adding `client_id=<IDENTITY_CLIENT_ID>`.